Lena, a Claude Enterprise admin at a publisher, wants twelve editors to try merged chat and Cowork while the security review is still running, without opening it to everyone else.

Roles make this pilot of unified Claude possible, provided her security team can accept the risk. The control is named Chat and Cowork unified, and the order matters:

1. Move everyone outside the pilot, except Owners and Admins, to a custom role that keeps their current access but not Chat and Cowork unified.
2. Give Chat and Cowork unified to the pilot role.
3. Turn it on in Organization settings > Capabilities.

She briefs the helpdesk first, then uses feedback to adjust settings and starter prompts. One consequence is worth telling the editors in advance: pilot members who are removed later keep their moved chats as read-only.